**Admin steps before teams can search company tools with Claude**

Two admin tasks come before a team can ask Claude questions across its company's connected data: customizing the shared project and curating the data sources for the organization. The condition applied even though Anthropic, on October 16, 2025, had already switched the feature on for every organization on the Claude Team and Enterprise plans. The feature gated by these steps is Claude's enterprise search.